**Guided demo (`01-guided-demo/`)**

The guided demo, stored in `01-guided-demo/` of the `anthropics/agent-sdk-workshop` repository, is a single agent built with the Python Claude Agent SDK and controlled by three boolean toggles. Attendees flip one toggle at a time and re-run the agent, which teaches the SDK primitives by showing them in action. All four stages use one task, a company briefing. Because the question stays the same from stage to stage, the answer can be seen getting progressively better.